**True or false: five claims about context editing**

Context editing is a beta feature of the Claude API that clears stale material from a long agent transcript. Decide on each claim before reading the answer.

**1. Cleared content is replaced with a short summary.** False. Context editing prunes, so what it clears is removed and nothing takes its place. Summarizing is what compaction does.

**2. `compact_20260112` is a third context editing strategy.** False. That type belongs to compaction, a separate feature used with the beta `compact-2026-01-12`. The reverse also holds: `clear_tool_uses_20250919` and `clear_thinking_20251015` are not compaction types.

**3. Clearing tool results and clearing thinking blocks are different strategies.** True. In `context_management.edits`, `clear_tool_uses_20250919` handles old tool results and `clear_thinking_20251015` handles thinking blocks.

**4. The params Claude sent in its `tool_use` blocks can be cleared as well.** True. Adding the optional `clear_tool_inputs: true` to `clear_tool_uses_20250919` removes them along with the results.

**5. Claude Sonnet 5.6 receives a warning before its tool results are cleared.** False. Neither Claude Sonnet 5.6 nor Claude Opus 5.6 gets one. A developer using either model has two options: test that the model saves the information it needs to memory in time, or list the tool in `exclude_tools`.